# Remote Control Defaults in the Claude Desktop Code Tab

Remote Control is the Claude Code feature that makes a local or SSH session visible on your other devices. A connected session shows up in the list at claude.ai/code and in the Claude apps on devices signed in to your claude.ai account.

In the Claude Desktop app, the defaults are under **Settings > Code** or **Settings > Claude Code**. The dropdown there, **Use Remote Control from your phone and other devices**, answers two separate questions: whether new Desktop sessions connect, and whether Desktop offers your folders to other devices so that they can start new sessions.

| Choice | New Desktop sessions connect | Folders offered to other devices |
| :- | :- | :- |
| **Off** | No | No |
| **Only continue existing sessions** | Yes | No |
| **Only start new sessions** | No | Yes |
| **Continue and start new sessions** | Yes | Yes |

Two choices keep new Desktop sessions from connecting: **Off** and **Only start new sessions**. A different pair withholds your folders: **Off** and **Only continue existing sessions**. **Off** is the only choice that belongs to both pairs.

You may see a switch named **Connect new sessions to Remote Control** in place of the dropdown. Turning it on or off sets whether new sessions connect. Desktop may also ask whether to connect new sessions, and the answer that declines is **Keep off**.

Once you decline through the dropdown, the switch, or that prompt, sessions you start in Desktop don't connect automatically. This holds even when the `remoteControlAtStartup` setting says that they should.